**The `/v1/skills` and `/v1/skills/{skill_id}` routes**

`/v1/skills` is the collection route of the Claude Skills API: `POST` runs CreateSkill to create a skill, and `GET` runs ListSkills to list skills. Adding a skill's ID gives the route for one skill, where `GET` runs GetSkill for its details and `DELETE` runs DeleteSkill to remove it. No `anthropic-beta` header is required, as the Skills API is out of beta.

```http
POST   /v1/skills              CreateSkill
GET    /v1/skills              ListSkills
GET    /v1/skills/{skill_id}   GetSkill
DELETE /v1/skills/{skill_id}   DeleteSkill
```